**Revising last quarter's deck with a Skill**

Imagine that a developer has a PowerPoint file from last quarter and wants Claude's `pptx` Agent Skill to update it. Supplying an existing file takes two steps on the Claude API, in a fixed order. The deck goes to the Files API as an upload first. The Messages API request that invokes the Skill then refers to the uploaded deck by means of a container upload block.